`client.organization.plugins.versions.list` is the Anthropic Python SDK method that lists a plugin's versions through the Claude Enterprise Plugins API. It takes the plugin ID as its first argument, and the example below passes `limit=50`. Iterating over the result with a `for` loop automatically fetches more pages as needed.

```python
client = anthropic.Anthropic()

versions = client.organization.plugins.versions.list(
    "plugin_01Hq3vX8kZcN2mB7pR4tY9wL", limit=50
)

# Automatically fetches more pages as needed.
for version in versions:
    print(f"{version.id}: {version.manifest_version}")
```